A medical writer assembling a Phase 2 protocol reaches the part about what happens when the study plan is not followed. She is unsure what this part has to cover.

Section 10.1.10, "Protocol Deviations," of the clinical trial protocol template in Anthropic's clinical-trial-protocol skill (anthropics/healthcare repository) gives three instructions. First, the protocol should describe plans for detecting, reviewing and reporting deviations from the protocol. Second, it should include a statement that deviations are not allowed, unless a statement is included in the investigator agreement. Third, provisions for approval of deviations can be described, which makes that item optional. The writer therefore drafts the detection, review and reporting plans, checks the investigator agreement to see whether it already carries the statement, and adds the statement to the protocol if it does not.